**Getting started with the Anthropic C# SDK**

The Anthropic C# SDK is the library that .NET applications use to call the Claude API. It ships on NuGet under the name `Anthropic`, works with .NET Standard 2.0 or later, and comes with `IChatClient` integration. Add it to a project from the command line:

```bash
dotnet add package Anthropic
```

A first program needs two namespaces: `Anthropic`, which holds the client, and `Anthropic.Models.Messages`, which holds the request types. The request is described by a `MessageCreateParams` object that sets a token limit, a list of messages and a model, and it is sent with `client.Messages.Create`.

```csharp
using System;
using Anthropic;
using Anthropic.Models.Messages;

AnthropicClient client = new();

MessageCreateParams parameters = new()
{
    MaxTokens = 1024,
    Messages = [new UserMessageParam { Content = "Hello, Claude" }],
    Model = Model.ClaudeOpus5_6,
};

var message = await client.Messages.Create(parameters);

foreach (var block in message.Content)
{
    if (block.TryPickText(out var textBlock))
    {
        Console.WriteLine(textBlock.Text);
    }
}
```

The reply is not a single string. Its `Content` property is a collection of content blocks, so the program walks through them one at a time. `TryPickText` succeeds when a block holds text and hands that block back through the `out` variable, and the words themselves are in `textBlock.Text`. Blocks for which the call returns false are skipped by this loop.

The call to `Messages.Create` is awaited, and it yields the complete response. The single `UserMessageParam` in the list carries the prompt, `MaxTokens` is set to 1024, and `Model.ClaudeOpus5_6` selects the model.